How does an AI system reach outside resources in a standard way while its context stays consistent over many interactions? An open protocol covers both needs: the Model Context Protocol (MCP). For developers working with the Claude API, tools and services compatible with that protocol can be integrated through a beta feature of the API called the MCP connector.